**Verifying an MCP tunnel connection on a Docker Compose host**

After setting up an HTTP forward proxy for a Claude Enterprise MCP tunnel on Docker Compose, check whether the tunnel client authenticated with Anthropic and whether it logged a capacity message. Change to the install's deployment directory first. A single filtered read of the `tunnel-client` log then answers both questions by matching `relay authenticated` and `at capacity`:

```bash
docker compose logs tunnel-client | grep -E "relay authenticated|at capacity"
```